A lab's research software engineer wants Claude to stop editing any of the group's GitHub repositories while it keeps reading the ones it already reads. She wonders whether she has to resend the read-only repositories to preserve them.

She does not. In Claude Tag, a Bundle grants Claude write access or read-only access to repositories, kept as two lists, and the beta Update Bundle Repositories endpoint of the Claude API changes them:

```
POST /v1/organizations/claude_tag/bundles/{bundle_id}/repositories
```

A list left out of the request is unchanged. A list sent as null or as an empty list is cleared. So she sends the write-access list empty (or null) and omits the read-only list entirely. Sending null for the read-only list would wipe it, because null means clear, not skip.